# Choosing the claim path or the direct path in cma-dispatcher

`cma-dispatcher` can give a CMA session its Kubernetes Agent Sandbox in two ways, selected with `-claim-mode`: the claim path (`sandbox_claim`) or the direct path (`direct`).

| | Claim path | Direct path |
|---|---|---|
| API version | `v1beta1` alone | `v1beta1` or `v1alpha1` |
| Object created | SandboxClaim naming `spec.warmPoolRef` | running Sandbox from the template, `shutdownPolicy: Retain` |
| Warm pool | used | not used |
| Resources preflight requires | `sandboxes`, `sandboxclaims`, `sandboxtemplates`, `sandboxwarmpools` | `sandboxes`, `sandboxtemplates` |
| TokenReview permission | required | not checked |

**The claim path fits** a cluster where `agents.x-k8s.io/<version>` serves `sandboxes` and `extensions.agents.x-k8s.io/<version>` serves the other three resources. Session pods come from the pool's template, so preflight confirms that the SandboxWarmPool's `sandboxTemplateRef` names the SandboxTemplate it inspects.

**The direct path is needed** on the GKE add-on, whose admission policy bans kubelet-issued credentials in sandbox pods. There the fetch container reads a fresh nonce Secret that the Sandbox owns. The Sandbox carries the same `anthropic.com/session-id` and handoff annotations a claim would, which makes it its own session handle. Preflight drops the warm-pool check.

The choice has to be explicit when you use `-api-version auto`: that setting needs `-claim-mode`, so a cluster upgrade cannot switch the path.

Some preflight requirements hold whichever path you take. The dispatcher Deployment needs `replicas: 1` and strategy `Recreate`, `work/stats` must succeed with the environment key, and SubjectAccessReviews must show that the dispatcher's ServiceAccount is allowed each RBAC verb it needs.